**When a mod's hooks run but its interface is absent outside the terminal**

Suppose a Claude Code mod (a plugin that hooks into Claude Code's events) shows its interface correctly in a terminal, yet nothing appears in the Desktop app or VS Code while its remaining hooks keep working. That pattern doesn't mean the mod failed to load. One possibility is that the app has no support for that particular render site or element, which the render sites and elements tables list per app. The other is a session type where the VS Code extension skips all drawing for mods.